Ninety days is the span that separates two fixes when MCP tunnel setup in Claude Enterprise rejects your own certificate authority (CA). In most cases that need a new CA, you add it to the tunnel first and supply it afterward. The exception is a CA unable to issue a server certificate for the full 90 days: leave it unrevoked for now if it's in use, and follow the procedure to replace your own CA. Both cases surface as `the CA that you supply is not usable`.